A game studio's release script uploads a level-design plugin and receives a `503`. The script treats every `503` as "nothing happened" and prepares to send the same files again.

That assumption is wrong for one case in the Plugins API for Claude Enterprise. When `error.details.error_code` is `registration_pending`, the status is `503`, but the upload got partway. The files were stored, and the step that did not yet succeed was making the plugin's skills available to members.

The script should therefore inspect `error.details.error_code` on a `503` and handle `registration_pending` separately, reporting it as "files stored, skills not yet available." More generally, an upload that ends in a `500`, a `503`, or a lost response might have been stored, so the script should not resend it blindly.